**Moving another coding agent's setup into Claude Code**

When you switch to Claude Code from another coding agent, your existing setup may include more than written instructions: MCP servers, commands, subagents, and skills. If the agent is a supported one, a single command transfers all four. It also handles instruction files such as `AGENTS.md` by appending a one-time copy of them to the matching `CLAUDE.md`. Run it inside a Claude Code session:

```text
/import
```